**Does the Claude API retry on another model after a refusal?**

*Quick one: if Claude Fable 5.2 declines my request, does the API switch to a different model automatically, or do I write that retry myself?*

It switches only if you ask. Server-side refusal fallbacks are an opt-in beta feature. Without the `fallbacks` parameter, a request that the safety classifiers on `claude-fable-5-2` decline simply stops, with `stop_reason: "refusal"`.

Once you opt in, a policy decline makes the API re-run the same request on the fallback model within the same call, so you don't send a second request for that rescue. Including it by default on Claude Fable 5.2 is the recommended practice. Add the header `anthropic-beta: server-side-fallback-2026-07-01` and this field to the Messages API body:

```json
"fallbacks": [{"model": "claude-opus-4-8"}]
```